How a save of a Security posture attestation is labeled in the Activity Feed of Anthropic's Compliance API depends on what came before it. With no existing attestation on the security control, the `action` is `attested`. With a different earlier value, it is `changed`. With an identical earlier value, `status` matches `previous_status` and the label is `renewed`, though on or before October 23, 2026 (UTC) such a save could appear as `changed`. An attestation that ended automatically (`lapsed`) and is then saved with its old value gets `renewed` as well, not `attested`.